**I passed a third-party plugin to `claude --channels`. Claude Code opened with no crash, but the channel does nothing. What happened?**

Check whether the plugin is on the effective allowlist. While channels are in research preview, `--channels` accepts only plugins on the Anthropic-maintained list or, if an admin has set the managed setting `allowedChannelPlugins`, on your organization's list. The channel plugins in claude-plugins-official make up the default approved set.

Passing anything else doesn't stop the launch. Claude Code starts normally, but the channel (the MCP server meant to push events into your session) doesn't register. The startup notice states the reason, so read that first.